**Side by side: the two Docker Compose installs of an MCP tunnel**

MCP tunnels on Claude Platform are in research preview, and their Docker Compose install comes in two variants. The table shows where they differ.

| | With programmatic access | Without (manual) |
|---|---|---|
| `setup` service | Present; it leaves the domain, token and certificates in `data/` | Absent |
| Token, certificates, CA registration | Handled by the setup component | Handled by you |
| `TUNNEL_DOMAIN` | `$(sudo cat data/tunnel-domain)` | **Domain** on the tunnel detail page in the Claude Console |
| `TUNNEL_TOKEN` | `$(sudo cat data/tunnel-token)` | Fetched with the eye icon next to **Token** on that page |
| `shutdown_timeout: 30s` in the example proxy config | Included | Not included |

The manual variant is the one to use when **Set up programmatic access** was not turned on, and it also suits local development and testing. When copying from the Console, expect a domain shaped like `abcd1234.tunnel.anthropic.com` and a token that starts with `eyJ`.

Apart from the timeout line, `config/mcp-proxy.yaml` has the same fields in both variants: `listen_addr: ":8080"`, `log_level: info`, `tunnel_domain`, `tls.cert_file: /data/tls.crt`, `tls.key_file: /data/tls.key` and `routes`.

The programmatic variant authenticates the setup component through Workload Identity Federation. Those federation tokens are short-lived, with a default life of 1 hour, and they expire automatically. Once setup completes, you have nothing to revoke on the federation side.